**`org_capability_grant_added` and `org_capability_grant_removed`**

`org_capability_grant_added` and `org_capability_grant_removed` are a pair of compliance activities returned by the Claude API's `GET /v1/compliance/activities`. They record that a capability grant was added to, or removed from, a workspace, a role, or a cloud account linked in the Verification Portal. Each one carries three descriptive fields: `grant_type`, a string naming the type of capability grant; `principal_id`, which identifies the principal, meaning the thing the grant was added to or removed from; and `principal_type`, the kind of principal.